**I'm adding a live side panel for one worker agent in my Claude Managed Agents app. Is there a feed scoped to that worker, and how do I know when it's done?**

Yes. In a Managed Agents (beta) multiagent session, every subagent runs in its own thread, and each thread has a stream at `GET /v1/sessions/{sid}/threads/{tid}/stream`. With the Python SDK:

```python
client.beta.sessions.threads.events.stream(thread_id, session_id=session_id)
```

Read events until `session.thread_status_idle` arrives, then break. Idle alone doesn't tell you the work finished, so look at that event's `stop_reason`, which has the same shape as the one on the session-level `session.status_idle`. The thread may be awaiting input, or it may be paused at the session's shared budget with `budget_reached`. Handle each reason the way your session-level loop already does.